The `computer_toolset_20260801` toolset is required for computer use with Claude Haiku 5.5 on the Claude API and on Google Cloud. Code written for Claude Haiku 4.5 is affected, because this requirement is one of the breaking changes between the two models. The requirement is stated for those two platforms specifically, so the platform on which the application runs determines whether it applies as described here.